**Q: Can I launch Claude Code without claude.ai connectors temporarily, no settings edits?**

Yes, use an environment variable. Set `ENABLE_CLAUDEAI_MCP_SERVERS` to `false` when you start it:

```bash
ENABLE_CLAUDEAI_MCP_SERVERS=false claude
```

The effect matches the `disableClaudeAiConnectors` setting: Claude Code turns off the claude.ai connectors that it fetches itself from claude.ai. What differs is the reach. The variable covers only the current shell session, so it suits a one-off run. If you later want the connectors off more lastingly, put `"disableClaudeAiConnectors": true` in a Claude Code settings scope instead.